# On-call notes: an audit turns up someone who should have no access

*Written by the administrator of a Claude Enterprise (claude.ai) organization that requires single sign-on. All requests use the Admin API with an Enterprise Admin API key.*

**09:10.** I started the group audit by listing our groups and recording `id`, `name` and `role_ids` for each. Those values let me pick out the two groups that carry sensitive roles.

**09:25.** Paging through `GET /v1/organizations/rbac_groups/{rbac_group_id}/members` produced the email of a vendor whose engagement ended last month. The vendor should be out of the organization altogether, so dropping the group membership is not enough.

**09:30.** My first idea was to disable the identity provider account and stop there. That step alone might not end Claude sessions that are already open. My second idea was a Claude sign-out alone. It ends sign-in sessions, trusted devices and OAuth tokens for our organization, yet the vendor could sign back in right away. Only removal, or a disabled provider account where single sign-on is required, keeps a person out.

**09:35.** I signed the vendor out of the identity provider, then found the member ID with the Python SDK and confirmed that the result was the right person:

```python
client = anthropic.Anthropic()

users = client.organization.users.list(email="vendor@example.com")

for user in users:
    print(f"{user.id}: {user.email} ({user.role})")
```

**09:40.** I sent `POST /v1/organizations/users/{user_id}/sign_out`, the beta sign-out request, with that `id`.

**09:45.** I disabled the account in the identity provider. The order was provider sign-out, Claude sign-out, and removal or disabling at the end.